**How to move a human-in-the-loop Claude Managed Agent from a stream loop to a webhook**

A prototype on Claude Managed Agents can service custom tool calls by reading `client.beta.sessions.events.stream(session_id=session.id)` in Python. That loop is good for development, but it does not survive a restart. These steps follow the production pattern of the Claude Cookbook MongoDB Atlas fraud-review example.

1. **Register a webhook for `session.status_idled`.** It takes the place of the streaming loop as the trigger. Note the spelling: the stream event is `session.status_idle`, and the webhook event is `session.status_idled`.

2. **Queue the case.** The webhook handler places the escalated case in a queue for a human reviewer.

3. **POST the result later.** Once the reviewer decides, send a `user.custom_tool_result` event so that the session resumes. The streaming version sends that event like this:

```python
client.beta.sessions.events.send(
    session_id=session.id,
    events=[
        {
            "type": "user.custom_tool_result",
            "custom_tool_use_id": custom_tool_use_id,
            "content": [{"type": "text", "text": json.dumps(result)}],
        }
    ],
)
```

For an escalation, `result` is a dictionary such as `{"human_decision": "reject"}`.

4. **Keep the data-tool handlers as they are.** The functions that query MongoDB are the same in both versions, and the trigger is the only difference.

5. **Clean up after a finished run.** The example archives the session and the environment, then closes its database connection:

```python
client.beta.sessions.archive(session.id)
client.beta.environments.archive(environment.id)
mongo.close()
```

6. **Decide separately about the agent.** Agents are reusable from one run to the next, so nothing requires archiving one. An archived agent stays archived, since the action is permanent.